"Where did my Word file go?" asks a developer at a nonprofit. A grant writer added a Word draft to a claude.ai project, yet the developer's collector, which gathers only file uploads, never picks it up.

The draft is there in another form. When claude.ai converts a document such as a Word file to text as it is added to a project, the Claude Compliance API reports it as an attachment with `type` `project_doc`. Every `project_doc` is a plain-text document: its MIME type is always `text/plain` and its ID begins with `claude_proj_doc_`, for example `claude_proj_doc_01YnT8sBcWvUtXzQpMkRfDgH`.

Fetch it with the Get project document content endpoint. Download file content is the endpoint for the other shape, `project_file`, which covers uploads like PDFs and images. These endpoints exist for Claude Enterprise organizations only and need a Compliance Access Key with the `read:compliance_user_data` scope.